The verification step for write tools in Claude's Microsoft 365 connector comes after a Microsoft Entra administrator has consented to the updated permissions and the tools have been enabled for the organization. Write tools let Claude send email, manage drafts and calendar events, create and update files, and send Teams messages. To confirm that they are active, ask Claude for a low-risk write action, for example: "Draft an email to myself, but don't send it."